# Code Review: A Modern-Only MCP Server with the Tasks Extension

The server under review implements Model Context Protocol (MCP) revision `2026-07-28` and supports only modern versions, those that use per-request metadata instead of an `initialize` handshake. Its `server/discover` result contains these capabilities:

```json
{
  "capabilities": {
    "tools": {},
    "extensions": {
      "io.modelcontextprotocol/tasks": {}
    }
  }
}
```

**Approved: discovery.** Servers MUST implement `server/discover`, and this one does. Clients may skip the call and invoke any RPC inline, so the handlers cannot assume that discovery came first.

**Approved: the Tasks entry.** `io.modelcontextprotocol/tasks` identifies the Tasks extension. The empty object is valid and means support with no additional settings; each extension defines the schema of its own settings object.

**Change required: declined versions.** The server returns `UnsupportedProtocolVersionError` for unknown versions but a generic error for known versions it chose to drop. Both cases MUST produce `UnsupportedProtocolVersionError` listing the versions the server supports.

**Change required: clients without Tasks.** The server applies Tasks behavior regardless of client support. As the supporting party, it MUST either revert to core protocol behavior or reject the request with an appropriate error. Extensions SHOULD document their expected fallback, so look for that guidance.

**Change recommended: the `initialize` error.** The current message names no versions. A modern-only server SHOULD name its supported protocol versions in any error it returns to `initialize`, on any transport. Legacy clients (`2025-11-25` and earlier) have no fall-forward mechanism, and this message may be the only diagnostic they can show users.